**Totaling what Claude Code subagents consume in tokens and cost**

Adding up `total_tokens` from `claude_code.subagent_completed` events does not give subagent token usage, because each event counts only the final request. Claude Code's OpenTelemetry token counter and cost counter metrics are the right data for such a rollup. The result will also contain requests made by agent-based hooks, which produce no subagent event but fall into the same category. Select that category by filtering either counter to `query_source` `"subagent"`.